A backend developer's Java build worked under Claude Code last week. After an update, the same build run by Claude can't download dependencies, although it succeeds in his own terminal.

The likely place to look is the sandbox, which restricts the commands that Claude Code runs. Claude Code 2.1.345 (December 10, 2026) changed the sandbox to look for the package `@anthropic-ai/sandbox-runtime` on the PATH. The release named this symptom and its remedy: if Java tools lose the network, reinstall that package with this option:

```
--prefix ~/.npm-global
```

The developer should add the option to his install command for `@anthropic-ai/sandbox-runtime` and then try the build again. The reinstall was given as the fix for Java tools that lose network access, so a developer whose tools still connect has no symptom calling for it.